**My Claude history in Office vanished after a Windows Microsoft 365 update. Clearing the add-in cache usually fixes Office glitches, so should I try that first?**

Don't. Clearing the Office add-in cache deletes the earlier data, and right now that data still exists. When a Microsoft 365 update on Windows (such as Version 2608 or 2609) opens the Claude for M365 add-in on an empty storage folder, nothing is deleted. Your chats and uploaded skills stay on the device, in the folder Office used before the update.

The add-in can't reach that folder, and support can't restore its contents into the add-in. Leave the cache alone and ask your IT team to restore the earlier store on the affected PC.